**Which Claude organizations can use a company login?**

A company that wants its staff to reach Claude through the same Identity Provider they use for other third-party applications, for example Okta or Google Workspace, is looking for single sign-on, usually shortened to SSO. The feature is offered on the Team plan and on the Enterprise plan, and Claude Console organizations can set it up as well. SSO is therefore not limited to Enterprise customers: a Team plan organization is also eligible.